**Which wins in the Anthropic Terraform provider: my fresh login or an old environment variable?**

*My shell startup file has exported `ANTHROPIC_AUTH_TOKEN` for ages. Surely the most recent sign-in takes priority?*

The variable wins, however recent the sign-in is. In the lookup order of the Anthropic Terraform provider (beta), an exported `ANTHROPIC_AUTH_TOKEN` overrides the login that `ant auth login` saved in your profile, the named configuration file that holds it. `ANTHROPIC_API_KEY` has the same effect, and either one alone is enough.

To have the provider use the profile, remove whichever variable is present from the shell in which you run Terraform:

```bash
unset ANTHROPIC_AUTH_TOKEN
unset ANTHROPIC_API_KEY
terraform plan
```

With neither variable exported in that shell, they no longer override your login.